**Connecting Box to the corporate-legal plugin**

The cold-start-interview skill of Anthropic's corporate-legal plugin (anthropics/claude-for-legal) uses Box as its example of telling a user how to connect a missing integration. In Claude Cowork the path is Settings → Connectors → Add → Box → sign in. In Claude Code the user adds the Box MCP to the config or does it via `/mcp`. The plugin still works without Box, with the user pasting documents, but connecting it makes document pulls automatic.